`ANTHROPIC_PROFILE` selects a configuration profile for the `ant` CLI, as does the `--profile` flag. Neither should name a profile when you use `ant` with Claude Models on Google Cloud (Anthropic managed), and no API key or authentication token should be set either. The CLI can use any one of these in place of the Google Cloud settings. It stops with an error if the named profile doesn't exist. With more than one credential set, `ant` prints a note naming the one it uses.